**`mcpServers` in the Claude Agent SDK**

The `mcpServers` parameter is the Claude Agent SDK's surface for MCP, and MCP is the feature that gives Claude structured tool access to an external service. It serves a different goal from the other extension features: skills supply reference material and workflows, and hooks run deterministic logic on tool calls. As with every feature you enable, MCP adds to the agent's context window.